**Q: I only have the bandwidth to push one belief about AI across my department. Which one?**

Start with "today's AI is the worst you'll ever use." Of the seven mindsets (beliefs about AI) in its tutorial "Building AI-fluent organizations," Claude Academy recommends this one for leaders who focus on only one. People who truly believe it keep coming back to retest old assumptions and try new things. Where the belief hasn't taken hold, people's ideas of what AI is capable of get frozen in time, and innovation stalls. An example would be someone who tried a task with AI once, saw it fail, and never tried it again.